A tutoring app might switch from "give hints only" to "show full solutions" halfway through a session. If its code for Claude Opus 4.7 or an older Opus model did this by reconstructing the conversation history with new instructions, that approach changes on Claude Fable 5.2. During the same migration, any beta header that the app sent for the context window comes out of its Messages API requests. The history stays as it is, and the new instruction goes in as a mid-conversation system message.